Noor's data-analysis app has a Stop button. Analysts pressed it to cut off a rambling answer and were upset to find that the long jobs running in the background had ended too. The button calls `interrupt()` in the Claude Agent SDK for TypeScript. Version 0.3.246 added the `perTaskStopAffordance` option: when it is set, `interrupt()` aborts only the current turn and keeps background agents and workflows running. Without the option, background agents and workflows stop on interrupt, which is what the analysts saw. They also stop for one-shot string prompts, so the option does not help there. Noor upgrades to 0.3.246 or later and sets `perTaskStopAffordance` on her interactive sessions, knowing that her one-shot string-prompt scripts keep the stop-everything behavior.